**Will `thinking.display: "omitted"` trim our Claude API bill?**

It won't. When Anthropic launched the `display` field for extended thinking on March 16, 2026, billing was unchanged. The setting existed to make streaming faster by leaving thinking content out of responses.

With `thinking.display: "omitted"` set, thinking blocks still appeared in the response, but their `thinking` field was empty. The `signature` on each block was preserved, which maintained continuity across turns in a multi-turn conversation. Choose the setting when you want quicker streaming and have no use for the thinking text, and leave your cost forecast as it is.